**Q: I opened a breakout folder in the Agent SDK workshop and was about to change `run.py` to customize my agent. Is that the right file?**

Leave `run.py` alone: it is the entry point and shouldn't be touched. The file to edit is `config.py`. Every breakout in Anthropic's Agent SDK workshop has the same layout:

```
{breakout}/
├── config.py
├── run.py
├── README.md
└── data/
```

`config.py` holds your component picks (tools and sub-agents) and the system prompt. `README.md` describes the scenario, gives test prompts and suggests what to try. `data/` contains the mock JSON that the tools read from. All breakouts also run on the same shared framework, which lives in `_shared/`.